A marina's berth-booking system is getting an agent that reconciles reservations, and its developer wants to know how little she can send to give that agent a place to run. In Claude Managed Agents (beta), that place is an environment, created with `client.beta.environments.create` in the Python or TypeScript SDK. The SDK adds the `anthropic-beta: managed-agents-2026-04-01` header for her.

Of all the body's fields, `name` is the only one marked required. `description` is an optional string. The `config` object holds `type` (`cloud` or `self_hosted`), `networking` (a `type` of `unrestricted` or `limited`) and `packages`. Key-value pairs go in `metadata`. A fuller body looks like this:

```json
{
  "name": "berth-reconciler",
  "description": "Matches bookings to berths",
  "config": {
    "type": "cloud",
    "networking": { "type": "unrestricted" },
    "packages": {}
  },
  "metadata": { "team": "harbor-office" }
}
```